Credentialless headers are one way to enable SharedArrayBuffer, the shared-memory web API, for the Zoom Meeting SDK for Web. The server sends:

```
Cross-Origin-Opener-Policy: same-origin
Cross-Origin-Embedder-Policy: credentialless
```

According to the Zoom plugin in Anthropic's knowledge-work-plugins repository, this pairing is more compatible with third-party content than the method that sets `Cross-Origin-Embedder-Policy` to `require-corp`, and its browser support is the same as that method's.